# Design note: MCP access for a project-tracking assistant

**Goal.** Give a Claude-based assistant tools from a remote Model Context Protocol (MCP) server using the MCP connector, which is in beta on every model. The service runs on Claude Models on Google Cloud (Anthropic managed), where the connector is offered in beta for all models through both the Messages API and Claude Managed Agents. The same holds on the Claude API and Claude Platform on AWS.

**Option A: Messages API.** Every request includes the server and a matching toolset. The assistant should have all of the server's tools, so the toolset omits `default_config` and `configs`:

```json
{
  "mcp_servers": [
    {
      "type": "url",
      "url": "https://mcp.example.com/sse",
      "name": "example-mcp",
      "authorization_token": "YOUR_TOKEN"
    }
  ],
  "tools": [
    {
      "type": "mcp_toolset",
      "mcp_server_name": "example-mcp"
    }
  ]
}
```

A beta header is mandatory here. On this platform, as on the Claude API, any of `mcp-client-2026-11-21`, `mcp-client-2026-09-15` or `mcp-client-2025-11-20` is accepted. A later move to Claude Platform on AWS or Microsoft Foundry would narrow the list to `mcp-client-2026-11-21` and `mcp-client-2025-11-20`, so the design uses `mcp-client-2026-11-21`.

**Option B: Managed Agents.** The server is declared on the agent. Credentials arrive per session through a vault reference, so the agent definition contains no secrets.

**Data handling.** Calls to `/v1/messages` that include `mcp_servers` fall outside zero data retention (ZDR) and are not HIPAA eligible. Anthropic's standard retention policy applies to data exchanged with MCP servers, including tool definitions and execution results.